`reason_code` values such as `high_risk` and `indeterminate` are meant for your client code, not for the people who use your application. Claude Managed Agents includes the code when the `auto` permission policy, under which the server evaluates each tool call, ends in `ask` or `deny`. Use it in two ways: as a value to branch on, and as data to keep in audit records. Do not display it as text to end users.